**Seeing which roles a Claude Enterprise organization has**

An administrator who wants a programmatic inventory of the roles in a Claude Enterprise organization can request one from the Claude API. A GET request to the path `/v1/organizations/rbac_roles` lists the organization's RBAC Roles, where RBAC stands for role-based access control. This operation is named List RBAC Roles. The plan condition matters: only Claude Enterprise organizations have access to the RBAC Roles API that contains it.